Maryland Community Compass was built by the Maryland State Innovation Team, working in partnership with Anthropic. The result is the State of Maryland's free neighborhood development platform, which centralizes data insights, funding resources, and support for businesses and communities statewide. Its Claude marketplace listing names the Maryland State Innovation Team as the builder and Anthropic as the partner in the work.